The formatting in a freight dispatcher's Zoom chat alerts keeps landing on the wrong letters. Nadia, the developer of the Windows app, measured how far into the text each word sits by counting bytes, and in one place she started counting from one.

Both habits conflict with how the Zoom Meeting SDK counts. The `start` and `end` arguments of the style methods on `IChatMsgInfoBuilder`, the chat message builder, are 0-indexed and use character positions, not byte positions. The Windows chat example in the partner-built Zoom plugin, in Anthropic's knowledge-work-plugins repository, names this among its common pitfalls.

She recounts with the first character as 0. In "Truck 4 is late", the T is position 0 and "late" covers positions 11-14. The example passes an end one past the last styled character, so she does the same:

```cpp
builder->SetContent(L"Truck 4 is late");
builder->SetBold(11, 15);
```